**Q: We run a migration as a chain of pull requests, some depending on others. What does the Project Artifact plugin show for that kind of work?**

For software projects driven by pull requests (PRs), the Project Artifact plugin automatically sequences the PRs on its status page to show their dependency order. It also pulls three kinds of information through the gh CLI, a command-line tool: live PR status, CI check results, and unresolved review threads.

Since that data comes via gh, the CLI is recommended for GitHub-based projects, although the plugin treats it as optional. The finished page is published as a claude.ai artifact that is private by default.